**I moved a skill from `.claude/skills/` onto our MCP server. It had `context: fork` and a `model` set, and neither seems to do anything now. What changed?**

The origin of the content changed. Since the server is what supplies an MCP skill, Claude Code ignores a set of frontmatter fields (the YAML at the top of `SKILL.md`) that work in local skills. Both of yours are on the list. The complete set of ignored fields is:

`allowed-tools`, `disallowed-tools`, `hooks`, `model`, `effort`, `context`, `agent`, `background`, `shell`, `paths`, and `metadata`.

If the skill depends on any of these, such as `context: fork` to run in its own subagent context, keep it as a local skill.